**Sent to the API but hidden from Claude**

A tool definition can travel in every Claude API request without Claude seeing it at the outset. The API keeps the definition available server-side for two jobs: running tool searches, and turning a `tool_reference` block (a pointer to a tool that was found) into the complete definition. For that reason the full definition stays in the `tools` array each time. Claude 4.5 and later models receive it in their context window only after a tool search discovers it. Adding `"defer_loading": true` to the definition produces this arrangement.